Guest lists, venue maps and vendor web pages all feed a wedding-planning assistant built on Claude, and the developer has started inventing a separate record format for each. One shape covers them all in Claude Platform's hillclimb eval report. The v2 state schema defines an `Attachment` as `{ kind?, ref, alt? }`, where `ref` points to the artifact and `alt` is an optional string.

Nine values are allowed for `kind`: `"image"`, `"svg"`, `"html"`, `"pdf"`, `"json"`, `"text"`, `"code"`, `"file"` and `"url"`. When `kind` is omitted, it is inferred from `ref`.

```json
[
  { "ref": "inputs/venue.pdf" },
  { "kind": "json", "ref": "inputs/guests.json", "alt": "Guest list" },
  { "kind": "url", "ref": "https://example.com/florist" }
]
```

The first entry carries only `ref` and leaves its kind to inference, while the other two state theirs.